**Opus 5.5 with fast mode is too pricey for our chat agent. Is there a cheaper option that's still reasonably quick?**

The Claude latency optimization cookbook (November 2, 2026) suggested Sonnet 5.5 at medium effort with prefetch, a loop change that saves the agent's first lookup. It described that setting as about a third of the cost of its chat agent pick, Opus 5.5 at low effort with fast mode, prefetch and bigger pages. The measured costs were $0.0162 versus $0.0557 per task.

Accuracy held up, at 97.1% against a 95% bar. What you give up is speed: median (p50) task time was 3.9 seconds rather than 2.3, about 1.6 seconds slower. These timings come from the cookbook's own eval and can shift with service conditions.